The "Answerable from memory" check in the audit guide of Anthropic's eval-audit-and-sweep skill concerns eval tasks about real, named entities, such as a specific person, repository, paper or event. Claude checks whether such tasks can be answered from a model's parametric memory, meaning recall alone, even though the intent is to test a skill like retrieval or tool use. When the goal is to measure whether the model can do the work, the guide says the subjects need to be obscure or synthetic enough that recall does not carry the task.